Aiko looks after the software at a small architecture firm. The marketing coordinator wants to add a plugin to Claude that reviews the firm's website for search problems, and Aiko keeps a simple inventory of each tool's parts and the addresses they reach. She asks what this one connects to.

The plugin is Website SEO Audit, made by Pagespool, and the "What's included" part of its Claude marketplace listing answers her question. One of the two items there is "Pagespool for SiteOne Crawler", and the listing states that it connects to api.pagespool.com. Aiko can record that component name and that hostname in her inventory. The other included item is website-seo-audit, described as an SEO (search engine optimization) audit of a website with new titles and meta descriptions to paste in.